A product manager at a bookshop chain wants the complete list of back-office operations the assistant can call. In the anthropics/commerce-agents repository, the Managed Agents merchant agent gets 18 merchant tools from the `merchant` MCP server.

Ten of them read: `get_business_snapshot`, `query_metrics`, `get_campaign_performance`, `search_listings`, `get_listing`, `get_inventory_alerts`, `get_order_issues`, `get_pricing_context`, `get_pending_changes` and `recall_memories`.

Five stage a change, which records a proposal without touching anything live: `stage_listing_update`, `stage_price_update`, `stage_inventory_action`, `stage_promotion` and `stage_campaign`.

The remaining three are `discard_change`, `save_memory` and `apply_change`. The last two are `always_ask`, so the session pauses for confirmation before either runs. These 18 are separate from the four presentation tools, which the business's portal executes.